**Getting the text of a skill from an MCP server**

The text of a skill file reaches a Model Context Protocol (MCP) client inside a `contents` array, each item giving the file's `uri`, `mimeType`, and `text`. Here is the result for a supporting-file-aware `code-review` skill's `SKILL.md`, under protocol revision `2026-07-28` or later:

```json
{
  "resultType": "complete",
  "contents": [
    {
      "uri": "skill://code-review/SKILL.md",
      "mimeType": "text/markdown",
      "text": "---\nname: code-review\ndescription: Review code using the team's checklist.\n---\n\n# Code review\n\nRead `references/checklist.md`, then review the diff.\n"
    }
  ],
  "ttlMs": 300000,
  "cacheScope": "public"
}
```

Instructions and supporting files are both requested by putting their URI in `params.uri`. The Skills extension reuses the existing Resources method for this, `resources/read`.